The `admin` Cargo feature of the `anthropic` crate turns on the Admin API in Anthropic's Rust SDK, which is in public beta. With it enabled, three entry points become available: `client.organization()`, `client.beta().organization()` and `client.beta().compliance()`. It is not among the default features (`rustls`, `log` and `managed-agents`), so it has to be requested explicitly:

```sh
cargo add anthropic --features admin
```